# How to Work the Top Two Rungs of the Access Ladder

These steps follow the custom-connector skill in Anthropic's Claude for Manufacturing plugin, which ranks seven ways of reaching a plant system. Tiers 1 and 2 both use an existing MCP (Model Context Protocol) server.

1. **Begin at the top.** Go down in order, stop at the highest rung that works, and give a reason for any rung skipped. Building a custom API wrapper is a mistake if a vendor MCP existed and nobody checked.

2. **Look for a vendor-native or hosted MCP (Tier 1).** It is real-time, vendor-maintained and costs nothing beyond setup, though the vendor's scope and limits carry over exactly. The skill records a research finding, a plan-tier check and a scope recommendation.

3. **Write setup instructions, not code.** For that specific system, cover:
   - the exact place in the vendor's admin console to generate credentials;
   - the scope to request, read-only unless a write is genuinely needed;
   - whether the customer's plan tier includes the MCP, and the next move if it does not;
   - where to enter credentials, stating explicitly that they must not be pasted into the chat;
   - a test call that shows real records back.

4. **Hand off.** The customer's admin generates the credentials and enables the connector; the test call follows once connected.

5. **If Tier 1 fails, consider a community or third-party MCP (Tier 2).** It is also real-time and cheap, needing evaluation and wiring. Nobody maintains it unless it is forked, and whoever wires it owns it once it breaks. The skill produces an evaluation of currency, maintainer, requested scope and security review, plus a recommendation and setup instructions. The customer or an engineer installs it.

6. **Report the cost of the landing.** Tell the customer what they gave up by not being one rung higher.